By default, a team lead with delegated access to smart reports in Claude Enterprise can't see the names or emails of individual users. Those details become visible to delegates only if the organization turns on one setting, which starts out off: **Allow attribution to individual users**. Even with it enabled, smart reports aren't designed for judging individual performance or for employment decisions and shouldn't be used that way.